After watching a one-time code land on an Anthropic web page during sign-in, cloud engineer Wei has a follow-up question: who actually trades that code for access to the company's Google Cloud project?

The Claude Office add-in does, and a network capture on a test machine shows it. Wei looks for the `POST` that exchanges the authorization code. It originates from the add-in frame. For Vertex AI it goes to `oauth2.googleapis.com`, and for an MCP connector it goes to that connector's authorization server.

The request includes the extra secret that the token endpoint requires. For Vertex AI this is the `client_secret` of the Google OAuth client his organization created. For an MCP connector it is the `code_verifier`, the random Proof Key for Code Exchange (PKCE) value the add-in generated locally. Searching the capture, Wei finds neither value in any request to `pivot.claude.ai`.